Sofia maintains build machines that run Alpine Linux. She pastes the Claude Code install command on a fresh Alpine 3.19 system and gets a `not found` error immediately.

The cause is missing packages. On Alpine and other musl-based distributions, the install command depends on both `bash` and `curl`, and Alpine includes neither by default. The command keeps failing until they are present, so she adds them first and then runs the installer:

```bash
apk add bash curl
curl -fsSL https://claude.ai/install.sh | bash
```

There is a second requirement beyond installation. Claude Code itself needs `bash` or `zsh` on these distributions, so one of the two shells has to stay on the machine afterward. Claude Code supports Alpine Linux 3.19 and later.